**What users should export before everyone moves to Claude Enterprise**

Before an administrator moves all Claude Desktop users from a cloud provider to Claude Enterprise, users need to export certain visual work they still want. The migration leaves it on the computer, inside the application-data directory of the cloud provider app, which is called Claude (third-party). The items to export are designs and slide decks. Design systems that users added on their own computers are left behind in that same directory.